**Two `mail` sections in one self-hosted Managed Agents settings file**

Picture a settings file where one colleague wrote a `mail` section near the top and another added a second `mail` section at the bottom. A self-hosted Claude Managed Agents server treats any pair of same-named sections as a settings error. The text to look for in the server log is `a key is written twice`. Combining the pair into one section is the fix, and a restart of the server comes after the edit.